**AWS gateway routing of Claude Console pages on Claude Platform on AWS**

The AWS gateway is where IAM actions govern Claude Console access on Claude Platform on AWS. These pages read and write through it: Files, Skills, Batches, Sessions, Environments, Credential vaults, Memory stores, Webhooks, Encryption keys, Workspaces (except spend limits), and Agents (except the **Observability** tab). The following reach Anthropic directly and bypass IAM action checks: Usage, Cost, Logs, HIPAA compliance, Spend limits, Rate limits (except the **Request higher limits** button), Agents overview (except the list of agents), and Compliance (except the **Compliance API** toggle).